`"reuse": "deployment"` in an `oauth_exchange` callback's reply lets the sessions on a self-hosted Claude Managed Agents server share one short-lived model gateway token. Have your assertion callback return it only when the token names your organization and no person.

```json
{ "assertion": "<signed JWT>", "reuse": "deployment" }
```

The other value, `session`, is the default. It restricts the token to the session named in the callback request, which is the right fit for a token that names a single user.